**Reading a 400 or 403 from a Plugin deletion**

When a Claude Enterprise organization's request to delete a Plugin through the Claude API fails, the field to inspect in the response body is `error.details.error_code`. On a 403 that field may read `sandbox_egress_restricted`, and on a 400 it may read `cmek_key_disabled`. General HTTP errors, which any method can produce, remain possible as well. Both named codes are ones that the Plugins API's Delete Plugin endpoint, `DELETE /v1/organizations/plugins/{plugin_id}`, can return.